**Meeting SDK vs Video SDK wording in Zoom's React Native docs**

The "Meeting SDK vs Video SDK wording inconsistency" is an item in the React Native troubleshooting notes of the partner-built Zoom plugin for Claude, kept in the anthropics/knowledge-work-plugins repository. It reports that crawled React Native docs include wording that the Meeting SDK wrapper is based on the native Video SDK version. The notes consider this a likely docs wording issue. Their advice is to align an implementation to the Meeting SDK package/version compatibility docs.